Break-even, the minimum price, what to charge and how to price an item are the Etsy seller questions assigned to one skill in the Claude marketplace plugin Product Pricing for Etsy. Starting from a profit or margin that the seller chooses, it arrives at the Etsy price required to earn that amount once all fees and costs are counted. The skill is named `price-for-target-profit`.